Over several weeks, data engineer Tomás has told Claude about his staging bucket in chat messages. Now he wants Claude Code to write up his trusted infrastructure for auto mode, the mode in which a classifier reviews tool calls, and he assumes those conversations will feed the result.

Those messages won't be read. The `/auto-mode-setup` command, which drafts `autoMode.environment` entries, always reads these sources in its scan:

* The project's `CLAUDE.md`, `README.md`, config files, and git remotes
* His `autoMode` and `permissions.allow` settings
* The hosts, buckets, and command names from commands Claude ran in his recent sessions in this project, never his messages

If the bucket is missing from the draft, Tomás can add it afterwards in `~/.claude/settings.json`. On his Pro plan the command needs v2.1.228 or later, or v2.1.233 or later on native Windows.